**Letting a second session resume the first**

For an agent's second session to continue from the point where its first session ended, the agent's knowledge has to be stored outside the active context window. The Claude Cookbook "Context engineering: memory, compaction, and tool clearing" (March 20, 2026) meets this need for agents on Anthropic's API with storage under `/memories`, and the developer can steer what the agent records there. The model operates the mechanism on its own, while the developer supplies the implementation: a file-backed memory handler.